**Q: What makes the cut? Priorities for a newsletter under the internal-comms skill?**

The company newsletter guide in the internal-comms skill of Anthropic's anthropics/skills repository lists five things for Claude to focus on when writing a company-wide update:

- Company-wide impact (not team-specific details)
- Announcements from leadership
- Major milestones and achievements
- Information that affects most employees
- External recognition or press

The list appears under the guide's "Prioritization" heading. It serves a newsletter that the entire company will read and that summarizes the past week or month, so the first item explicitly sets company-wide impact against details specific to one team.